# Glossary: Claude API tool-use terms

**Tool bucket.** One of three groups into which every Claude API tool falls, sorted by where the code runs: user-defined tools (client-executed), Anthropic-schema tools (client-executed) and server-executed tools. The bucket settles what your application is responsible for.

**Client-executed.** Run by your application's own code rather than by Anthropic's servers.

**`tool_use` block.** The part of an API response in which Claude calls a client-executed tool. For a user-defined tool it carries the tool's name and a JSON object of arguments, which your application extracts before it performs the operation, whether that is a database query, an HTTP call or a file write.

**`tool_result` block.** The block that carries a client tool's output back to Claude. It travels in the next request.

**Server-executed tool.** A tool whose code Anthropic runs: `web_search`, `web_fetch`, `code_execution` or `tool_search`. You enable it in the request and never construct a `tool_result` for it.

**`server_tool_use` block.** A record in the response of which server tool ran and what came back. Execution has usually finished by the time you see one, which leaves your application only the final answer to read. The two main exceptions are a paused loop and a turn in which Claude also calls a client tool.

**`pause_turn`.** The `stop_reason` value that marks a paused server-side loop. The work is incomplete, and re-sending the conversation, paused response included, lets Claude continue.

**Async tools.** An optional technique for a slow user-defined tool. Your application answers the call with a `tool_result` block before the tool has finished and sends the output later. The standard client tool loop has to be changed to support them.